Late on release day, Olu read a community patch from a fork of his data-pipeline tool, posted one command so that the automated review could run, and went to dinner expecting a passing check. It was still pending when he returned.

He had vouched for the commit, which Claude Approvals keeps separate from approving. Vouching, done by someone with write access, lets classifiers such as Code Review run for that commit, and those runs are billed:

```
@claude approvals rerun 8b41d0e6c27f935a1e6d4b08f3a92c750d18e6b4
```

Outside observe mode, if a policy rule covers a changed file, the check still needs an approval from a maintainer (a person with write access) other than the opener. Olu didn't open the pull request, so he can approve in a new comment, with the full SHA that forks require:

```
@claude approve 8b41d0e6c27f935a1e6d4b08f3a92c750d18e6b4
```

Each command must be its comment's only text.